Drafting, sending and organizing email, managing calendar events and changing mailbox settings are all tasks that Claude can carry out for a user in Microsoft 365. Each of them changes something instead of only reading it, so each requires write tools to be switched on. Those tools are part of Claude's Microsoft 365 connector, a feature for Team and Enterprise accounts.